# Questions and answers: retry, repair or move on after a failed compaction

These answers cover on-demand compaction, the Claude API beta (`compact-2026-09-04`) that condenses a conversation into a signed `compaction` block.

**Which error means simply retry?**
A 529 `overloaded_error` whose `error.details.error_code` is `compaction_unavailable`. It marks a temporary server problem in creating a block or reading a returned one.

**Can my handler rely on error codes alone?**
No. Only some 400s include a code starting with `compaction_`. Parameter errors, such as a field incompatible with `compaction`, carry just a message, and most messages explain what to remove or resend.

**Which failures require repairing `messages`?**
For `compaction_block_misplaced`, delete the summarized messages ahead of the block so it leads the list. For a 400 caused by several blocks, send the newest one only. For `compaction_nothing_to_summarize`, supply at least one `user` or `assistant` message. If the final `assistant` turn has a tool call awaiting its result, send that result before compacting.

**What does `bound to a different conversation` mean?**
This 400 occurs on models with preserved thinking when a thinking block in the compaction request fails the prefix check. Deal with the error in code and compact afterward.

**The status was 200 but `content` is empty. Should I resend?**
That depends on `stop_reason`. Raise `max_tokens` after `"max_tokens"`, which indicates a truncated summary. Trim `instructions` or messages after `"model_context_window_exceeded"`, since the summarization prompt didn't fit. After `"tool_use"`, add `instructions` telling the model not to call tools.

**When should the application just continue?**
After `"end_turn"`, where no text came back, and after `"refusal"`, where the request was declined and `stop_details` gives the policy category. Proceed with the existing history; compaction can be attempted later.